Sofia used to ask Claude Code to keep watching a slow data import with no time limit. After an update, the watch ends within half an hour even though the import is still going, and she wonders whether something broke.

Nothing broke. Claude Code 2.1.271, released on September 14, 2026, changed watches made with the Monitor tool so that they always have a deadline. The deadline is at most 30 minutes, and at most 10 minutes in single-prompt `-p` runs. Claude is notified to re-arm the watch, which means setting it again.

This behavior replaced the `persistent` option, which had no timeout. Sofia should stop asking for `persistent` and expect a long import to be covered by re-armed watches. If she moves the job into a `claude -p` script, the shorter 10-minute ceiling applies.